**Glossary: terms for Claude API beta headers**

**`anthropic-beta`.** The HTTP request header that opts a Claude API call into an experimental feature. Its value is the beta's name. In a raw request it sits beside the other headers, for example in a `POST /v1/messages` that also carries `Authorization: Bearer YOUR_API_KEY`, `anthropic-version: 2026-10-21` and `content-type: application/json`.

**Beta name.** The exact string placed in `anthropic-beta`. The documentation of each feature states which string to send.

**Endpoint-specific header.** A beta name that a whole beta API requires on every request to its endpoints. The `client.beta` namespace of the Claude client SDKs adds these automatically, so only callers making raw HTTP requests write them. The next three entries are the endpoint-specific headers.

**`managed-agents-2026-04-01`.** Required on each request to the Claude Managed Agents endpoints `/v1/agents`, `/v1/sessions` and `/v1/environments`. On Claude Managed Agents for Amazon Bedrock it has a further use: memory store endpoints on that platform take this name instead of `agent-memory-2026-07-22`.

**`mcp-tunnels-2026-06-22`.** Required on each request to `/v1/tunnels`, the MCP tunnels endpoint.

**`agent-memory-2026-07-22`.** Required on each Claude API request to `/v1/memory_stores` and its sub-resources. On those endpoints it replaces `managed-agents-2026-04-01`. The SDK chooses the correct header per endpoint without being told.

**Non-combinable headers.** Endpoint-specific headers that apply to the same endpoint but cannot be sent together. A Claude API memory store request with the following header names both, and it receives a `400` error:

```http
anthropic-beta: managed-agents-2026-04-01,agent-memory-2026-07-22
```